**What to check when Claude Code says 1M context is off**

A Claude Code user who sees `1M context is turned off` is being told that 1M context is disabled, and the message traces to one named variable. That variable is the place to begin troubleshooting, whether the text appeared in the CLI, the Desktop app or a cloud session. Its exact name, in capitals with underscores, is:

```
CLAUDE_CODE_DISABLE_1M_CONTEXT
```